**From work in progress to a pull request**

While a feature is still being built, a developer needs routine commits, and once it is finished, a push and a pull request. One slash command covers each stage:

```bash
/commit           # during development
/commit-push-pr   # when ready
```

The second command analyzes all commits in the branch for the pull request description, so the earlier commits are taken into account. This pairing is one of the tips in the README of the Commit Commands Plugin, which Anthropic publishes in the anthropics/claude-plugins-official repository.